# Troubleshooting Claude Code cloud sessions

**`claude --teleport` is unavailable.** Teleport, which pulls a cloud session into your terminal, works only with claude.ai subscription authentication. With an API key or Console account sign-in, run this in your shell and sign in with claude.ai:

```bash
claude auth login
```

Organization members who sign in to claude.ai should ask an Owner whether cloud sessions are turned on.

**A cloud session won't connect to your computer.** Connecting is supported on Pro, Max, Ultra, and Team plans, and only in a session you started yourself outside a project. Compare your Claude Desktop version with the minimum:

| Plan | macOS or Linux | x64 Windows |
| - | - | - |
| Pro, Max, Ultra | v5.11492.5 | v19.28495.0, rolling out gradually |
| Team | v19.28495.0 | Not listed as supported |

Team has one more condition. An Owner must turn on both **Remote Control** and **Remote tool calling** at **Organization settings > Claude Code** (claude.ai/admin-settings/claude-code).

**The Changes card is nowhere to be seen.** The card sits in the panel beside the chat and shows line counts such as `+42 -18` after Claude pushes its changes to a branch. For a hidden panel, click **Activity panel** or **Show session rail** in the session's title bar. If neither button appears, open the title bar's **⋯** menu, choose **View options** or **More > View options**, then **Show session rail**. Clicking the line counts opens the diff view.

**The diff ignores your repository's diff configuration.** This is expected. Claude Code builds these diffs from raw git blob content, so diff drivers and `textconv` filters set up in the repository aren't applied.